What will the weekly note actually ask the firm? That is the question from Ravi, a general counsel deciding whether to let his team use drafted check-ins.

In the litigation-legal plugin of Anthropic's GitHub repository anthropics/claude-for-legal, the oc-status skill uses one skeleton for every status email to outside counsel, with four numbered items:

1. Status since the last update captured in the matter's `history.md`.
2. Upcoming deadlines, asking the firm to confirm its coverage plan and any dates to add.
3. Decisions pending: open questions from `matter.md` that need outside counsel input.
4. Budget against the authorization in `matter.md`, with any variance to flag.

If no decisions are pending, item 3 is omitted and the list renumbered. A fifth item, a specific ask drawn from the open questions in `matter.md`, is added if it is material and relevant.